Tom, a warehouse supervisor, has connected his spreadsheets to Claude and remembers only that last quarter's file was called something like "pallet counts." He wants Claude to track it down from the title, and he would also like a brand-new file for the coming quarter.

The Google Sheets plugin in the Claude marketplace has a boundary that matters here: Claude works on spreadsheets that the user links to. Finding spreadsheets by name and creating new ones both call for a second connection, Google Drive.

Tom has two routes for the old file. He can locate it himself and give Claude the link, after which Claude can read, analyze, and update it. Or he can connect Google Drive as well, which lets Claude find the spreadsheet by name. For the new quarter's spreadsheet, connecting Google Drive alongside Google Sheets is the step he needs.